**Q: Writing an on-call runbook. What's the procedure, in order, when Claude's structured output stops with `schema_enforcement_failed`?**

Models later than Claude 5.5 can return this stop reason when a response doesn't match your JSON schema. Recover in four steps:

1. Throw the response away. Run none of its tool calls, and keep it out of the conversation history.
2. Resend the request from your own code. It is valid, so it can succeed. Server tools might have run already and can run again. On a message thread, use a new create request.
3. After a second failure, confirm that the prompt and the schema ask for the same keys and values.
4. If they agree, log the request or pass it to a person. Don't drop it.